**`IClosedCaptionController::EnableReceiveSpokenLanguageContent()`**

`EnableReceiveSpokenLanguageContent(true)` enables receiving the original spoken-language content of live transcription in the Zoom Meeting SDK for Windows. It is a method of `IClosedCaptionController`, the interface for captions and transcription, and it returns an `SDKError`. The Zoom plugin's example in anthropics/knowledge-work-plugins makes it the last of four calls when starting transcription with translation, directly after the translation language has been set.

```cpp
// Enable receiving original spoken language content
err = g_captionController->EnableReceiveSpokenLanguageContent(true);
if (err != SDKERR_SUCCESS) {
    std::cerr << "Failed to enable spoken language content: " << err << std::endl;
}
```